# Worked example: estimating a Zapier bill for 40 work orders a day

The Zapier reference (`use-zapier.md`) of the build-connector skill in Anthropic's Small Business plugin requires a cost estimate in front of the business owner before any build. Zapier bills per task, and a task is roughly every `execute_zapier_*_action` call that runs.

**Volume.** The count of monthly calls comes from the owner's own numbers. An owner handling 40 work orders a day generates about 1,200 a month.

**Tier.** Current plans and task allowances are at `zapier.com/pricing.md`. Claude is told never to quote pricing from memory, because Zapier changes tiers and allowances regularly.

**Overage.** The estimate states what happens past the limit. Plans differ on whether calls pause or bill as overage, and a paused plan is silent.

**The same volume as a Zap.** A Zap is a standing automation on Zapier's side that runs without Claude. Every action step that runs on every record that gets through is a task, so steps are counted per event. If all 1,200 work orders passed through two action steps, the count would be about 2,400 tasks. The reference says to place a Filter by Zapier step immediately after the trigger, before any action that costs a task, on the narrowest condition the scope defines, such as open work orders only. Filtered-out runs are cheaper than full runs, and the reference calls this filter the single biggest lever on the monthly bill.

**A much larger volume.** For something like a nightly pull of two thousand records, per-task billing becomes absurd. Claude is to stop and say so plainly. That is still no reason to hand-build against the app's raw API, and a scheduled export is usually the right answer.